Sprint planning at a paper mill's IT department stalls on one question: who does what once the maintenance crew's vendor-supplied Claude assistant gets Anthropic's added safeguards? The lead developer wants owners written next to each task.

With Enterprise Frontier Safeguards (EFS, in beta) through a vendor, two duties land on the customer company. It holds its own bucket and key, and the vendor helps to set them up. The mill's team also reviews each Safety Case, so that task needs a named owner inside the company.

One line on the plan has to be removed. The developer had assumed that Enterprise Data Controls would apply to this traffic, but Enterprise Data Controls doesn't cover requests through a vendor. EFS itself reaches these requests only if Anthropic approves the company and the vendor supports EFS.